At a small logistics company on Claude's Team plan, several engineers ask the office administrator, Tomás, how each of them should collect a personal share of the money included for API work. He has started drafting individual instructions.

He can discard the draft, because the monthly API credits on a Team plan are claimed once for the whole team. A single Owner or Primary Owner links one Claude Console organization and claims the pooled credit, which combines $20 per Standard seat and $100 per Premium seat and is capped at $500 a month. On claude.ai, that owner goes to Organization settings > Billing, selects "Link organization" under API credits, picks or creates the Console organization, and reviews the Supplemental Credit Terms. The choice matters: only one organization can be linked, and changing it later requires contacting support.